Say an application wants every answer from Claude Fable 5.2 to open with a one-line summary. The supported method is to state that requirement in the system prompt. Writing the first words of the answer into the assistant message and letting the model continue would produce a 400 error on Claude Fable 5.2, on Claude Mythos 5.2, and on Claude Fable 5.1 alike. The rejected technique is called prefilling the assistant message.